**A Java port that can't find its helper list**

A parking-garage operator is porting an agent setup to Java. The developer wants the agent to be able to launch large jobs with many helpers, including an existing rate-table checker, but `predefined_agents` isn't recognized in the Java code.

Both controls belong to dynamic workflows in Claude Managed Agents (beta), the feature that lets an agent write a program to run many agents. In the agent's `multiagent` block, the `workflows` setting turns the feature on or off. Within `workflows`, the `predefined_agents` list names the predefined agents that a run can use, so the rate-table checker goes there.

The spelling depends on the SDK language:

| Language | Names that differ |
|---|---|
| Java, PHP | `predefinedAgents` |
| C#, Go | `Multiagent`, `Workflows`, `PredefinedAgents` |

In Java, the developer needs `predefinedAgents`.